Scenes saved by a screenwriting tool sometimes stop right at a character's quoted line, yet the logs show no error. The developer had wrapped the Claude stream in error handling and assumed that bad tool input would throw.

The save tool uses `eager_input_streaming: true`, so the Claude API streams its input without validating it. The Python and TypeScript SDKs accumulate that input with a tolerant partial-JSON parser. Malformed input often comes back as a silently truncated object rather than an exception: an unescaped inner quote ends the string early, and trailing garbage is dropped. Dialogue with an unescaped quotation mark would produce exactly this symptom.

An exception is therefore not a dependable signal. The parsed input must always be validated against the tool's schema before the tool runs, for example with `schema.safeParse(block.input)` in TypeScript or a pydantic model in Python. The tool should also run only when `stop_reason == "tool_use"`.